Noor watches a fleet of Claude Code runners whose hosts have machine-generated names. On her monitoring dashboard she can't tell which one sits in which rack, so she keeps a spreadsheet that maps hostnames to locations.

The Claude Code self-hosted runner (public beta, Team and Enterprise plans) lets her pick a readable name with `--client-label <label>`, or with the variable `SELF_HOSTED_RUNNER_CLIENT_LABEL`. The runner sends this label when it registers, and it uses the host's hostname when none is given. The same value appears as the `client_label` label of the `claude_code_self_hosted_runner_info` metric, where Noor's dashboard can read it.

```bash
claude self-hosted-runner --environment-secret-file /etc/runner/secret --client-label rack-b-03
```

The option requires Claude Code v2.1.248 or later.